A new data analyst logs in to Claude Desktop on third-party (3P) without trouble, but her requests are turned away by the company's LLM gateway. The engineer who maintains the gateway, which runs LiteLLM, wonders how a successful login can lead to refusals.

When sign-in succeeds and the gateway refuses requests, the gateway's own validation is what to examine. The engineer checks three things that the gateway validates, namely the audience, the issuer and the keys, and compares them against the token that the gateway receives.

LiteLLM adds a further condition: it rejects any user who has no LiteLLM user record. The engineer therefore also confirms that a record exists for the analyst and creates one if it is absent. Creating user records in LiteLLM is part of setting up single sign-on for the gateway.